**How do I shut off one of the Anthropic hosts that sessions reach by default through the self-hosted Agent Proxy? I only care about the blog.**

Add the host to a Claude Tag bundle as a blocked domain. In sessions that the bundle applies to, the block overrides the default access that Claude Code's self-hosted Agent Proxy (beta) gives to those Anthropic hosts.

Two things can surprise you. If another bundle allows the same host, check which entry takes precedence before relying on the block. Also, blocking `claude.com` with no path pattern blocks every path on it, so you would lose `claude.com/docs` and `claude.com/resources/articles` along with `claude.com/blog`.